**Q: If someone turns off the Organization policy switch, the required Claude Approvals check will just block merges in repos that have no policy of their own, right?**

No, the opposite normally happens. While the **Organization policy** switch is off, a **Claude Approvals** check that's required on the default branch normally ends neutral in a repository that has no policy file (`.claude/approvals.yml`). GitHub counts a neutral result there as passing, so the required check doesn't hold the pull request back.

Before the switch is turned off at **Organization settings > Claude Ship**, check how GitHub treats stale approvals in each repository that will be left with no rules, and stop requiring the check there. Afterward, dismiss Claude's approving reviews on those repositories' open pull requests.